On the ops screen of an agricultural analytics product, a crop-report job turns red with a message that suggests too many attempts. The on-call developer assumes that the error was a passing glitch and that all background work has died with it.

Both assumptions can be wrong. In Claude Managed Agents (beta), a `session.status_idle` event with the stop reason `retries_exhausted` means that the agent's turn failed on an error. There are two ways to get there: the retries ran out, or the error is one that can't be retried, such as a billing failure.

The stop reason describes the agent's turn only. If the agent used dynamic workflows to start a workflow run, a background program running many agents, that run might still be running when the idle arrives. The screen should go on listing the run as open until its `workflow_run.status_ended` event comes in.